**Q: I've built a slash command for a Claude Code plugin and I'm worried nobody will find it or take it seriously. What does the plugin-dev guidance suggest?**

Two Marketplace Success principles in the command-development skill's `marketplace-considerations.md` (plugin-dev plugin, anthropics/claude-plugins-official) address this. A command is discoverable when it has a clear name, a good description and searchable keywords. It is professional when it has polished presentation and consistent branding. The reference's branding example puts the command name in a heading, adds the line "Part of the [Plugin Name] suite", lists documentation, support and community contacts, and ends with "Powered by Plugin Name v2.1.0".